A case timeline that shows where it is unsure serves counsel better than one that over-tags with confidence. That reasoning, given in Anthropic's own skill instructions, governs events whose importance falls between two levels. An event that could be 🔴 Key or 🟡 Relevant receives 🟡, and one that could be 🟡 or ⚪ Background receives ⚪. In both cases the entry also carries `[SME VERIFY — borderline significance call]` inline, and counsel's decision replaces the first call. The rule belongs to `/chronology` in the litigation-legal plugin of the claude-for-legal GitHub repository.